**The classifier only exists in auto mode, right? I run Claude Code in `acceptEdits` with allow rules for Claude in Chrome, so those browser actions should never be reviewed.**

That isn't quite right. The classifier is the model that reviews actions instead of you in auto mode, but it can also review a Claude in Chrome action that an allow rule matches when you're in another mode. This applies in Manual mode (config value `default`), in `acceptEdits`, and in `dontAsk`.

So an allow rule covering a browser action doesn't guarantee that the action skips review, and switching among those three modes doesn't change that.